**What goes in `metrics.md`**

`metrics.md` is the file in a `/claude-api hillclimb` flow directory for metrics that are aggregates by nature. These are computed across eval cases rather than per row, and inter-rep consistency (agreement between repeated runs) is one example. The file holds a table that compares the variants of the Claude-powered app on such a metric. The full report viewer renders it, so the comparison itself is on record instead of a prose account of it.